**Timeline: from setup to an unattended report in Claude for Manufacturing**

Claude for Manufacturing is an Anthropic plugin, published in the `claude-plugins-official` repository on GitHub. It reports the morning numbers, quotes make-to-order jobs, diagnoses breakdowns and writes nonconformances and 8D problem-solving reports, using one dataset joined from a plant's existing systems and exports. A plant's path to an automatic morning report can run in this order.

**Stage 1: questions.** The `onboarding` skill asks about the plant's ERP (enterprise resource planning), CAD, maintenance and document systems, and it tests the four systems that the plugin works with. Documents that the user drops in reduce the questions, since the skill asks only what they don't answer.

**Stage 2: learning the plant.** The same skill learns the exports, the shift pattern and the vocabulary.

**Stage 3: the handback.** Setup ends with a list of what is still missing, which skills are limited as a result, and how every other named system could be connected.

**Stage 4: reports on request.** A supervisor says "morning report" and receives exactly the same page that a schedule would deliver. According to the plugin's README, this is a legitimate start that still returns ninety minutes to the supervisor.

**Stage 5: reports on a schedule.** The report is Chain 3, the morning plant pulse. It asks nothing, it is idempotent (safe to repeat), and if last night's export did not land it runs anyway and says so at the top. The plugin cannot wake itself, so the user creates a scheduled task in Cowork, or uses Claude Code's own scheduling, pointed at "run the morning production report for yesterday". The file `shared/scheduling.md` has the details.